For a moving company's quote assistant, a Python developer is wiring up resends of refused Claude requests and has two doubts: which settings belong on the very first call, and how to leave a parameter out when there is nothing to put in it.

Fallback credit (beta on Claude Platform) bills a retry on another model at cache read prices when it carries the refusal's token. Its calls go through `client.beta.messages.create`. Anthropic's recovery example puts the beta header and `cache_control` on the original request and on every retry, through one function:

```python
client = anthropic.Anthropic()


def send(model, messages, token=None):
    return client.beta.messages.create(
        model=model,
        max_tokens=1024,
        cache_control={"type": "ephemeral"},
        messages=messages,
        fallback_credit_token=token or anthropic.omit,
        betas=["fallback-credit-2026-07-01"],
    )
```

The expression `token or anthropic.omit` passes the token when one exists and omits the parameter otherwise, so the same function covers both kinds of call.